If Claude lists TripAdvisor ahead of Booking.com, or the reverse, in response to a trip-planning request, the position signals what is probably useful to the person asking. It does not reflect a partnership deal. This is how Claude sequences connected apps, the outside services a person has linked to it, any time more than one of them could help with the same request.